The manager-report skill in the Common Room plugin has a separate method for each kind of name a user might mention. A team is found by listing Personas and matching, with abbreviations allowed, so "BDR" matches "Business Development Representative". A rep is found by running `groupBy: ["rep"]` on the team and reading `repId`. A play is found through objectType `Segment` with a `stringFilter` on `segmentName` using `like`. Near-duplicate play names are common, so Claude is told to ask or to say which one it used.